**Q: Who has permission to switch off Anthropic's tips-and-offers emails for a Claude Enterprise org? I assumed only the Primary Owner could.**

It isn't limited to the Primary Owner. On Enterprise plans, both Owners and Primary Owners can change the "Email updates from Anthropic" setting, which governs emails to members about new features, tips, and occasional offers. A member whose custom role includes Owner access can change it as well.

Having the right role doesn't guarantee that you'll find the switch, though, because the setting isn't available for every Enterprise organization. If you're an Owner and it doesn't appear for you, contact Support.